Sometimes a coder already has a code in hand, such as "E11.65" or "0DTJ4ZZ", and wants to know what it describes. What helps is the code's short and long descriptions together with its HIPAA transaction validity status. In Claude's ICD-10 connector, the tool that returns those details for an exact, known code is `lookup_code`.